Product name, date, revenue and usually quantity all come from a single export covering the last 90 days, so one file is enough for the sales analysis. A Square user finds it under Reports, then Item Sales, as a CSV. In PayPal the route is Activity, then Download, choosing "Completed transactions" as CSV. QuickBooks offers it under Reports as "Sales by Product/Service Detail", in Excel or CSV form. These are the exports Claude asks for when the content-strategy skill in Anthropic's Small Business plugin runs with no connectors.